Hana develops a Model Context Protocol server on a desktop in her home office, and she would like to poke at it from a laptop on the sofa. The MCP Inspector runs on the desktop, but the laptop can't reach it, because the Inspector binds `127.0.0.1` by default.

To reach the MCP Inspector from another machine on the LAN, she binds it to the desktop's specific address:

```bash
HOST=192.168.1.50 mcp-inspector
```

A specific address needs no opt-in flag. The default origin allow-list, the set of browser origins that the Inspector accepts, follows the bind host. As a result, `http://192.168.1.50:6274` is accepted from the laptop with no further configuration. The Inspector's backend spawns processes, so Hana keeps authentication on and leaves `DANGEROUSLY_OMIT_AUTH` unset now that others on the network can reach it.